**Get Skill Usage (Claude Analytics API)**

Get Skill Usage is part of the organization Analytics group in the Claude API. It returns usage for each skill on a given day, and the response uses cursor-based pagination. The endpoint takes the GET method:

```http
GET /v1/organizations/analytics/skills
```

Per-skill activity data for a given day is described in the Analytics reference by the `AnalyticsSkillActivity` object.